DestVI and scArches each have their own branch in the decision tree of the scvi-tools skill in Anthropic's bio-research plugin. DestVI is recommended for spatial data that needs cell type deconvolution, and its steps are in `references/spatial_deconvolution.md`. scArches is recommended when a pre-trained reference model exists and a query dataset is to be mapped onto it, with `references/scarches_mapping.md` as the file to read.